A volunteer is building a synopsis-writing tool in C# for a film festival. The organizers gave him a Google Cloud project and nothing else, and the Claude client raises an error. He has no login for the Claude Console.

What he lacks is the workspace ID. On Claude Models on Google Cloud (Anthropic managed), the beta SDK clients, including C#'s `AnthropicGoogleCloudClient`, need either a workspace ID or a base URL, and they raise an error when both are absent. The workspace ID is read from `ANTHROPIC_GOOGLE_CLOUD_WORKSPACE_ID` and the base URL from `ANTHROPIC_GOOGLE_CLOUD_BASE_URL`.

A workspace ID starts with `wrkspc_` and appears in the Claude Console under Settings > Workspaces. Since the volunteer cannot open the Console, he has to ask an organizer who can, and then set the value:

```bash
export ANTHROPIC_GOOGLE_CLOUD_WORKSPACE_ID=wrkspc_...
```